**Where the answers and interpretation go**

When a formative math check is built, the correct answer has to sit somewhere other than the student handout. It goes in a teacher document that reprints each item in full and adds an interpretation guide and a what-to-look-for summary. The same document includes a meta block along with focus and progression callouts. Anthropic's `k12-check-for-understanding` skill, published in the GitHub repository anthropics/k12-teacher-skills, names this document `cfu_[topic-slug]_teacher.html`, with the slug standing for a few lowercase hyphenated words such as `equivalent-fractions`.